The MCP Enterprise Interest Group, where practitioners document requirements gaps in production deployments of the Model Context Protocol, keeps its discussions vendor-neutral. Product-specific and vendor-specific solutions are out of scope, and conversation has to stay on protocol-level patterns. Participants take part as practitioners sharing deployment experience and requirements, not as representatives promoting commercial solutions.